**Is `latest_version_id` ever empty on a new Skill?**

*I figured a freshly created Skill has no versions yet, so I'm handling a null `latest_version_id`. Do I need that branch?*

You don't. In the Claude API's beta Skills endpoints, a Skill holds at least one version, which means the `latest_version_id` string on a `BetaSkill` object is always set. That includes the object returned by Create Skill (`POST /v1/skills`).

The field contains the ID of the newest Skill Version. It also tells you what a `latest` reference resolves to: when something points at a Skill's `latest` version, the version it gets is the one identified by `latest_version_id`.